Cache write pricing on the Claude API depends on duration: 1.25x for the default and 2x for the 1-hour option, multipliers to confirm against current pricing. The higher rate is recovered only through cache misses that the longer duration prevents, which suits a loop that waits on a human between turns. With gaps beyond an hour, the 1-hour duration costs more than the default. With pauses well short of an hour, a `max_tokens: 0` keep-alive request can beat it, more so on models whose cache reads are cheapest.